**How many numbers describe one word?**

Sofia, a product manager preparing a briefing on Claude and other language models, wants a slide stating how many numbers a model uses to represent the meaning of each piece of text. She hopes for one figure that covers everything.

She is asking about embedding dimensions. An embedding is the multi-dimensional score a model assigns to each token (a chunk of text with a numerical ID). An LLM embedding has thousands of dimensions, and the exact number varies by model. A common size in open-weight models is 4,096:

```
2 dimensions       "cat" = [ 8.0,  3.5 ]
3 dimensions       "cat" = [ 8.0,  3.5,  1.0 ]
4,096 dimensions   "cat" = [ 0.031, -0.184, 0.772, …, -0.094 ]
```

Her slide should say "thousands, varying by model". If she includes 4,096, she should label it as common among open-weight models, not as a figure for every model.